**The `[⧉ …]` IDE selection pill in the Claude Code prompt**

`[⧉ …]` is the pill that Claude Code 2.1.271 (September 14, 2026) introduced as the IDE selection indicator in the prompt. The pill wrapped along with the prompt text instead of squeezing multi-line prompts. Deleting it with Backspace left the IDE selection out.